# Migration tickets for agent features on self-hosted Claude Managed Agents

A team moving its agents from the hosted service to its own Claude Managed Agents server filed one ticket for each agent feature that behaves differently.

**Ticket A: prepare workers for memory stores**
Our support agent uses a memory store. On our server, our own workers sync memory stores. Prepare them the same way as for memory stores in self-hosted sandboxes. The store itself must be created again, since the server starts empty and nothing can be imported from the hosted service.

**Ticket B: audit scheduled deployments**
The weekly digest runs as a scheduled deployment. These have extra limits on a self-hosted server. Check what a scheduled deployment can use, compare that with the digest agent, and find out when runs are late or skipped.

**Ticket C: decide on dynamic workflows**
This beta feature runs agents' scripts inside our server. It's on by default, so leaving this ticket open means leaving the feature enabled. Done when someone records a decision to keep it or turn it off.

**Ticket D: review agents with async tools**
On our server, such an agent makes every tool call directly and doesn't write a script for the calls. Whether we can use async tools at all depends on the inference provider: with a model gateway, or with Amazon Bedrock in AWS GovCloud, create sessions without them. This ticket is blocked until the provider is confirmed.

Tickets C and D both mention scripts but ask different things. C is about a server feature, and D is about how sessions are created.